# The life of a Message Batch in the Claude API

A Message Batch is a group of Message creation requests sent together. The Message Batches API has an endpoint for each stage of a batch's life.

**Creation.** The caller sends the batch of requests to `POST /v1/messages/batches`.

**Waiting.** `GET /v1/messages/batches/{message_batch_id}` retrieves one batch. The endpoint is idempotent and can be used to poll for completion. For a wider view, `GET /v1/messages/batches` lists all Message Batches within a Workspace and returns the most recently created ones first.

**Optional cancellation.** At any time before processing ends, the caller may send `POST /v1/messages/batches/{message_batch_id}/cancel`. Once cancellation is initiated, the batch enters a `canceling` state. In that state the system may complete any in-progress, non-interruptible requests before it finalizes the cancellation, so some requests can still finish after the cancel call.

**Results.** The response from the retrieve endpoint has a `results_url` field, and a request to that URL gives access to the results. The results endpoint, `GET /v1/messages/batches/{message_batch_id}/results`, streams them as a `.jsonl` file.

**Deletion.** `DELETE /v1/messages/batches/{message_batch_id}` deletes the batch.

In order, a batch that is never canceled uses these calls:

```
POST   /v1/messages/batches
GET    /v1/messages/batches/{message_batch_id}
GET    /v1/messages/batches/{message_batch_id}/results
DELETE /v1/messages/batches/{message_batch_id}
```